A dental hygienist keeps her investments at Scalable Capital and already uses Claude to plan her week. She wonders whether she could ask about her money in the same conversation, instead of switching between apps to look something up.

The Scalable Capital plugin does this. Listed in the Claude marketplace on claude.com, it connects Claude to Scalable Capital so that users can explore their Scalable Capital portfolio, research securities and manage their investments. To get it, she opens the Scalable Capital listing and chooses "Add to Claude". Her Scalable account connects to Claude only once she has authorised it. The listing also warns that AI makes mistakes, that Scalable Capital does not provide investment advice, and that she bears the risks of investing.